Three lines of Python are enough to notice that a different model has taken over a Claude API stream after a refusal, which can happen when the server-side fallback beta (header `server-side-fallback-2026-07-01`) is enabled:

```python
block = event.content_block
if block.type == "fallback":
    model = block.to.model
```

They fetch the block that is opening, check whether it marks a switch, and record the incoming model in the `model` variable. Their place in the Python SDK stream loop is the case for `content_block_start` events.